**Q: I've used Anki every day since college. Now that I have the law-student plugin, I figure I'm supposed to move everything over to its flashcards skill?**

No. The flashcards skill in the law-student plugin of Anthropic's claude-for-legal repository lists replacing Anki among the things it does not do. Its advice to someone in your position is direct: "If you already have a flashcard habit, keep it."

The skill is meant for the times when you're in chat and want to drill without switching apps. It describes itself as "Not a full SRS system" and uses simple Leitner-style buckets, in which cards move between the stages new, learning, review and mastered.